`deadline-calculator` and `alert-writer` are the Renewal Watcher workers (anthropics/claude-for-legal) that do not touch untrusted documents. The `deadline-calculator` / orchestrator tier has `Read`, `Grep`, `Glob` and `Agent` tools and no connectors. `deadline-calculator` is pure computation over the JSON returned by `repo-reader`, the worker that reads the contracts, plus the playbook configuration on disk, with no MCP and no web. `alert-writer` is the Write-holder, with `Read`, `Write` and `Edit` and no connectors. It produces `./out/renewal-alerts-<YYYY-MM-DD>.md` and emits a `handoff_request` for Slack delivery.